**Pricing the instruction**

Pricing the instruction is a check made before spending a round of an eval hill-climb whose goal is lowering a Claude-powered app's cost, when the candidate change is prompt text. Compute what the instruction itself adds:

```
per-request input tokens × requests per case
```

Compare that amount with the saving the instruction is predicted to bring. Some candidates disqualify on paper, with no eval run needed.